A motor carrier looked up during a Claude conversation can be saved straight to the user's FlitIQ pipeline from that same conversation. This ability belongs to subscribers on FlitIQ's Pro and Team plans. It is part of the FlitIQ — FMCSA Carrier Intelligence plugin, whose tool list includes `flitiq_save_carrier`.